Callers to a municipal waste service can leave a written complaint, and the developer of the dispatch tool has been routing them with a long list of keyword rules: "missed pickup" goes to one queue, "broken bin" to another. The rules misfile anything phrased in an unexpected way. Asking Claude to judge the complaint is the obvious next step, but the dispatch code needs a value it can branch on, not a paragraph.

Structured outputs on Claude Platform fit this job. The developer sends a JSON schema, a description of the fields the answer should have, together with the request, and Claude's response follows that schema. With a field such as `category` in the schema, the dispatch code reads that field from the JSON and sends the complaint to the matching queue. The example request for classifying feedback uses `claude-opus-5-6`, one of the supported models.